**Open pull requests that still carry Claude's approval**

Approving reviews that Claude left on open pull requests can go on being counted by GitHub until someone dismisses them. For that reason, a cleanup pass closes out the process of turning off Claude Approvals, Claude's pull request check. Once Approvals is off at your chosen scope, find each open pull request with an approval from Claude and use GitHub to dismiss that review.